A ticket at a catering-quote platform says: "Leftover disk from a removed agent session, please wipe." The developer has the session ID but only the ticket's word that the session is gone.

Self-hosted Claude Managed Agents on Kubernetes calls for proof first. With the server's port forwarded and `ANTHROPIC_API_KEY` set, ask the server through the `ant` CLI:

```bash
ant --base-url http://127.0.0.1:8400 beta:sessions retrieve --session-id <session-id>
```

If a session prints, it still exists, so stop there. Only `404 Not Found` with `Session not found` permits the next step, which removes the Kubernetes object that owns the volume:

```bash
kubectl -n cma delete sandboxes -l anthropic.com/session-id=<session-id>
```

That form is for Google Kubernetes Engine (GKE). Other clusters use `sandboxclaims`. The session's files disappear with the object, except when the storage class's reclaim policy is `Retain`.